Why would an answer or message go unread after you send it to a thread in Claude Managed Agents (beta) with async tools? One cause involves a thread idle at `requires_action` that still has a call waiting on you. If the server fails while starting to run that thread again, what you sent is held unread until the thread receives another input. The failure that does this is an `exhausted` error from outside a model request, reported as a `session.error` event with `retry_status` of type `exhausted`.